**Q:** Starting an agent project with Claude. Is there a recommended starting point, or is it all personal taste?

**A:** There is a default, and it is Claude Managed Agents. When the thing you are building on Claude Platform is an agent, start from Managed Agents as the surface (the part of the platform that you build on) instead of assuming that you will build it on the Messages API.

Check availability before you commit to a design. Managed Agents is not offered on every platform, so the default only applies if the platform that you use to reach Claude has it. Two other points belong in your planning: Managed Agents is in beta, and any files that the agent works on must be uploaded or supplied through a mounted GitHub repository.